A draft pull request at a language-school chain empties a whole list in `values.yaml`. The list holds entries for the lesson-plan server and the timetable server, plus the company proxy, which was added there for the move to proxied traffic. The author's aim was only to clean up after that move.

The list is `networkPolicy.egress.mcpServers` in the Helm chart of an MCP tunnel for Claude Enterprise, and the draft removes too much. When finishing the egress policy on a running stack, only the forward proxy's temporary entry comes out. The two server entries stay.

The removal belongs to a change that ends the pods' direct route to Anthropic: `networkPolicy.egress.anthropic` first gets the forward proxy's IP ranges and port, and the change is applied afterward. None of it goes ahead until the tunnel client's `doctor` check shows each pod using the forward proxy.